**Can I just multiply my Claude Haiku 4.5 token counts by 1.3 to get Claude Haiku 5.5 numbers?**

Only for a first estimate. The figure of about 30 percent more tokens on Claude Haiku 5.5 is an approximation, and the exact increase depends on the content of the text. Two prompts with equal token counts on Claude Haiku 4.5 won't necessarily have equal counts on Haiku 5.5, which uses the newer tokenizer shared with Claude 4.7 and later models.

When a number drives a real limit or a cost forecast, recount your actual prompts against Haiku 5.5 instead of scaling the old value. A flat multiplier also misses a second effect in multi-turn chats: Haiku 5.5 retains thinking blocks from every earlier assistant turn as input tokens, whereas Haiku 4.5 retained only those of the latest turn.